**Recipe: growing an agent toolset entry in four steps**

This recipe builds the `tools` entry for the built-in tools of Claude Managed Agents, starting from the minimum.

1. **Start with the type.** `{ "type": "agent_toolset_20260401" }` is complete on its own, since no other field is required. It enables all eight built-in tools.
2. **Set the baseline.** The optional `default_config` object applies to every tool. It takes `enabled` (a boolean) and `permission_policy`, which decides whether calls run, wait, or are evaluated by the server. Use `enabled: true` and the `auto` policy.
3. **Remove the web tools.** The optional `configs` array holds overrides for single tools and accepts the same two settings. Add `web_fetch` and `web_search` with `enabled: false`; the remaining six tools stay on.
4. **Put a person in front of the shell.** An entry for `bash` with `always_ask` replaces `auto` for that tool alone, so every shell command waits for approval.

```json
{
  "type": "agent_toolset_20260401",
  "default_config": { "enabled": true, "permission_policy": { "type": "auto" } },
  "configs": [
    { "name": "web_fetch", "enabled": false },
    { "name": "web_search", "enabled": false },
    { "name": "bash", "permission_policy": { "type": "always_ask" } }
  ]
}
```

Each entry identifies its tool through `name`. None of the three carries a `type`, because in a request the server infers it; the value would be the same as `name`. Responses always include it, so expect `"type": "bash"` when you read the configuration back. If the job later needs a web tool, its entry is also where the web settings go: `web_search` and `web_fetch` entries accept them alongside `enabled` and `permission_policy`.